Access Transparency is the feature that gives an organization on Claude Platform a record whenever someone at Anthropic views its data. Each record is delivered as an `anthropic_access` event in the organization's Compliance API Activity Feed. Access Transparency has boundaries: it doesn't cover every piece of data in an organization, so an event is produced only where the access falls within its coverage.